**Q: After upgrading `ant`, could a script that mixes a heredoc with flags behave differently? We override a few fields from the command line.**

That depends on the type of field being overridden. Anthropic's `ant` CLI merges a JSON or YAML stdin body with flags, and a flag wins over the same top-level scalar or array field. For arrays, winning means replacing the whole stdin array.

Objects are where versions can differ. If an object such as `model` on `beta:agents create` appears in both places, the winning side can depend on the `ant` version. Set it in the body or in flags, never both. This beta command is safe, with `model` only as a flag and `--name` overriding the scalar:

```sh
ant beta:agents create --name "My Agent" --model '{id: claude-sonnet-5-6}' <<'YAML'
name: Research Agent
system: |
  You are a research assistant.
YAML
```